Eli runs a three-person design studio and pays for a Max account. This morning he messaged the assistant in his team's chat workspace, as he has before, and got a notice where he expected an answer.

The Claude Code 2.1.334 changelog explains it under Claude Tag. It reports the removal of the earlier Claude in Slack app's remaining answers in workspaces that are not connected to Claude Tag. Pro and Max accounts are included, so Eli's plan does not exempt him. According to the changelog, most people now get a notice instead.

The condition to check is the workspace: the removal applies to Slack workspaces not connected to Claude Tag, and Eli's studio workspace is one of them.